Each Friday, technical writer Sam checks a folder of drafts for broken links by hand. A local scheduled task in Claude Code Desktop (Claude Desktop 1.1.5368 or later) can run that check on his machine.

1. In the **Code** tab, click **Scheduled** in the sidebar or its **More** menu.
2. Click **New task** or **New**, choosing **Set up manually** if that menu appears.
3. Enter a name and instructions.
4. Expand **Advanced settings** and, on the **General** tab, turn on **Only on this computer**.
5. Select a **Local folder**. **Create** stays unavailable until one is picked.
6. Pick a schedule preset in the **Trigger** card.
7. Choose a permission mode and model, then click **Create**.

Desktop asks Sam to trust the folder if he hasn't yet. Apps that show **Routines**, a **Local** and **Cloud** menu, or a full page use a full-page form instead.